The CTO of an itinerary-writing product for tour operators is listing every dependency by maturity before signing multi-year deals. One row is still blank: the mechanism that lets each operator's private deployment charge Claude usage to that operator.

That mechanism is the per-customer access token of Linked billing, and it comes from Claude Platform OAuth. Anthropic classes Claude Platform OAuth as a Beta Service, meaning prerelease software. It is provided under your agreement with Anthropic, such as the Commercial Terms of Service, and under the Service Specific Terms. Its endpoints, parameters, and behavior can change during the beta, and it might not be suitable for production use. The CTO marks the row as beta, sends both sets of terms to whoever reviews the deals, and budgets time for adjusting the token-calling and token-refreshing code if the service changes.